Lost-pet posters are the most used feature of an animal shelter's PHP site. A volunteer coder wants Claude to turn a few details into poster text, and she is hunting for a class to instantiate for the prompt.

In the Anthropic PHP SDK, a message can be written as a plain associative array with two keys: `'role'` says who is speaking, and `'content'` holds the words. Those arrays go in a list passed to the `messages:` named argument, next to `model:` and `maxTokens:`:

```php
$message = $client->messages->create(
    model: Model::CLAUDE_OPUS_5_6,
    maxTokens: 1000,
    messages: [
        [
            'role' => 'user',
            'content' => 'Write a short poster for a missing grey cat named Biscuit.',
        ],
    ],
);
```

The brackets are nested because the outer array is the list and the inner one is the single user turn. This sends the request to `claude-opus-5-6` through the Claude API.